The README of Anthropic's Design plugin (`anthropics/knowledge-work-plugins`) lists five categories of MCP integration, the connectors to outside tools, each with examples:

- Design tool (Figma): pull designs, inspect components, access design tokens.
- User feedback (Intercom, Productboard): raw feedback, feature requests, NPS data.
- Project tracker (Linear, Asana, Jira): link designs to tickets, track implementation.
- Knowledge base (Notion): brand guidelines, design principles, research repository.
- Product analytics (Amplitude, Mixpanel): usage data for research synthesis and design decisions.

The full list of supported integrations is in the plugin's `CONNECTORS.md`.